**How an unattended Claude Code session gets past a dangerous `rm` prompt**

A terminal session left alone can keep working even when Claude proposes removing a critical path such as `~`. After two minutes with no reply, Claude Code rejects the command and gives Claude guidance on what to do in its place. If you are present and need longer to read the command, hit any key while the prompt is open, and it stays until you respond. This is the time limit on the critical-path permission prompt, which can be shown in `auto` and `bypassPermissions` modes on Claude Code v2.1.281 or later.